**Reply to a colleague: what happens to effort when we leave Claude Opus 4.8**

Hi Tomas,

You asked whether our contract-drafting assistant must move off Claude Opus 4.8 this quarter, and whether swapping the model name is enough.

Nothing forces the move yet. Claude Opus 4.8 is marked "Active (legacy)", which means we can keep calling it. It was released on May 28, 2026, and the earliest possible retirement is a year later, May 28, 2027. Anthropic does advise considering a migration to Claude Opus 5.6.

A name swap alone changes our settings, because our requests to the Claude API never set the effort parameter. Claude Opus 4.8 uses adaptive thinking, where the model chooses how much to think and effort steers that choice. With nothing set, we get its default of `high`. On Claude Opus 5.6 the same request gets `medium`. The thinking mode differs as well: Claude Opus 4.8 is listed as "Adaptive" and Claude Opus 5.6 as "Adaptive (always on)". Capacity carries over unchanged, with 1M tokens of context and 128K of max output on both.

You also suggested pinning the thinking amount with `budget_tokens`. That is extended thinking, the manual mode of earlier Claude models. For Claude Opus 4.8, the control to use is effort.

One current model does share the `high` default on the Claude API: Claude Fable 5.2. It has always-on adaptive thinking, a 1M-token window and 128K max output. At $8 input and $40 output per million tokens, its base price is the highest in the current lineup. I suggest that we set effort explicitly first, and then compare the models on twenty of last month's drafts.

Priya